**Q: How does Canopy get built and shipped in Anthropic's long-horizon coding agent demo?**

The Canopy build plan in the archived anthropics/riv2025-long-horizon-coding-agent-demo repository defines three build outputs. Running `npm run build` in frontend/ produces the dist/ folder. The backend's Lambda handlers are bundled by esbuild, a step that the AWS CDK handles. Running `cdk synth` produces the CloudFormation template for the infrastructure.

Deployment goes through CI/CD (continuous integration and delivery). GitHub Actions runs `cdk deploy` and then an S3 sync is part of the same pipeline, according to the plan's note: "Deployment handled via CI/CD: GHA runs cdk deploy + S3 sync".